**Question from a consultant:** I'm setting up file checks for two clients. One uses customer-managed keys and the other has zero data retention. Should I plan a different design for each?

**Answer:** One design serves both as far as those two arrangements go. Neither zero data retention nor customer-managed keys changes how file checks work: a covered claude.ai upload is still described to the organization's AI security server, which allows or denies it before the file is stored or reaches Claude. Do confirm that each client is eligible. File checks are in beta for Claude Enterprise organizations, and some can't use them, such as those on a HIPAA-ready Enterprise plan.